**Embedding a chunk along with its summary**

A retrieval augmented generation (RAG) system does not have to embed its document chunks exactly as they come. One alternative adds a step: Claude condenses every chunk into a brief summary, and the embedding is computed from the summary and the original text combined, so neither is discarded. Anthropic's Claude Cookbook RAG guide from July 2, 2024 calls this summary indexing and presents it as Level 2, following the Basic RAG pipeline of Level 1.